**`mcp-name:` for NuGet packages**

For NuGet packages, `mcp-name: $SERVER_NAME` is the ownership token that the MCP Registry (currently in preview) checks for in the package README. `$SERVER_NAME` MUST match the name of the Model Context Protocol (MCP) server in `server.json`. Hiding the string in a comment is allowed. A boundary such as whitespace or `-->` has to follow it, because a trailing period stuck to the name stops the match.

```markdown
# Azure DevOps MCP Server

This MCP server manages Azure DevOps work items and pipelines.

<!-- mcp-name: io.github.username/azure-devops-mcp -->
```